**What to send Anthropic when Google Cloud keeps refusing Claude's token**

If Google's token exchange rejects Claude's token, or the service account impersonation after it is refused, Claude reports `injection failed` with HTTP 502 without saying which check failed. When the troubleshooting checks for this Claude Tag federated agent access connection all pass and the problem remains, contact your Anthropic account team. The item from Google Cloud that belongs in the report is the audit log entry. Add the time with its time zone and Claude's error text, and leave the token out.